After testing a staging gateway with the `ant` CLI, the developer of a fitness-tracking app notices that his other programs now send the staging label with their Claude API calls. He never configured them to do so.

Earlier he had exported `ANTHROPIC_CUSTOM_HEADERS`, the environment variable that adds HTTP headers to `ant` requests. The CLI is not its only reader. Once the variable is exported, other programs in that terminal that read it send the same headers, and these include Claude Code and programs that use the SDK.

If the header is meant for one `ant` command only, he can set the variable in front of that command without exporting it:

```bash
ANTHROPIC_CUSTOM_HEADERS="X-Environment: staging" ant models list
```

The variable works with the latest version of `ant`. Exporting suits the case where those other programs should send the headers too.